Priya, a backend developer, is splitting a monolith into services with Claude Code. Before each big design choice, she pastes Claude's plan into another chat with a stronger model for a second opinion.

Claude Code's advisor tool does this inside the session. It pairs the main model with a second, typically stronger model that Claude consults at key moments: before committing to an approach, when stuck on a recurring error, or before declaring a task complete. Priya chooses the advisor model, and Claude decides when to call it:

```
/advisor opus
```

Her main model must support the advisor. The tool is deprecated and turns off in January 2027, and Anthropic recommends choosing a single strong model with `/model` instead. It requires the Anthropic API, Claude Platform on AWS, or Claude Models on Google Cloud (Anthropic managed).